The eval-audit-and-sweep guide gives three tips for evals that are CLIs rather than libraries. Check for a `--save-to` or `--output-dir` flag before resorting to diffing a results directory. Read tokens and cost from the harness's own results file rather than re-deriving them from price tables. Make the sweep runner resumable by skipping a cell (one model and parameter combination) only when its results file contains the expected number of examples, not merely when the file exists. A crashed run can then restart without re-paying for finished cells or accepting half-finished ones.